The creation time of a Console Admin API key (`sk-ant-admin01-...`) can decide whether it is accepted. A key that predates an organization's access to Safety Cases is refused with 403 Forbidden when it requests them. Creating a fresh Admin key during the period when the API is available is the remedy. Reading a flagged message is different, as its 403 may come from other causes with different message text. Both behaviors belong to the Safety Cases API in the Claude Compliance API.